To save memory, the author of a board-meeting prep assistant wants to discard each message once the Claude API confirms it has been saved. He inspects a response for a "stored" flag and finds nothing.

No such confirmation exists. With message threads, a Messages API beta (header `message-threads-2026-08-12`) that keeps a conversation server-side for a short time, neither a create response nor a continue response says whether the API stored that turn. The answer arrives with the next continue request, which returns a 404 with code `thread_not_found` if the thread can't be continued.

At that point the assistant must replay, sending the full conversation with `system` and `tools` in a new create request. That only works if it still has every message. The application stays the source of truth, so he keeps his own complete copy and writes the replay path in the first version.